`agent` and `environment_id` are the two arguments that tie a Claude Managed Agents (beta) session to resources that already exist. In the Anthropic Python SDK, `client.beta.sessions.create` receives `agent=agent.id` and `environment_id=environment.id`, so the agent and the environment have to be created first. The call shown also sets a `title`, and the new session's ID is read from `session.id`.

```python
session = client.beta.sessions.create(
    agent=agent.id,
    environment_id=environment.id,
    title="Script-writing session",
)

print(f"Session ID: {session.id}")
```